When Claude Code refuses every prompt, even in `claude -p`, after an organization has set up in-app cloud provider sign-in (Google, Workforce Identity or Entra ID) in the Enterprise Admin Console, the developer may not yet have completed that in-app sign-in. The refusals continue until they do. The command depends on where the developer works: someone who uses VS Code opens a terminal and runs `claude auth login --organization-gateway`, and other developers type `/login` inside Claude Code.